A contractor preparing a law office's move from Claude Desktop on a cloud provider to Claude Enterprise was told to raise three retention keys to `3650` so that idle sessions survive and migrate. He finds `chatSessionRetentionDays` and `codeSessionRetentionDays`, but where he expected `taskSessionRetentionDays` the configuration has `coworkSessionRetentionDays`.

That is the earlier name of the same Claude Desktop key. He should put `3650` under whichever name the configuration already uses, and if both names appear, he sets both values. The rule is stricter when settings come from a Claude apps gateway. There the name to use is `coworkSessionRetentionDays`, and the retention keys go into the catch-all policy and also into every other policy that sets any of them. All of this happens before Claude Desktop is updated, because deleted chats and sessions can't migrate.